Arjun, a pharmacology postdoc, has run the same weekly analysis for so long that he suspects he skips steps when describing it. He wants a second view and a record he can keep.

An exercise in the Claude Academy course AI Fluency for Scientists (beta) gives him both. First, on his own, he picks a workflow he repeats and lists its steps. Next, in his course chat, he asks Claude to break down the same workflow into a table of steps, inputs, processes, outputs and checks, after asking him up to five questions. He answers Claude's questions and compares its list with his to see whether they land somewhere different.

When the table is right, he saves it by writing in the same chat:

```
Save the table in my folder as a file called “workflow steps.”
```